# One Zoom Phone Call, From Webhook to Recording

This sequence arranges advice from the phone reference of the Zoom plugin, a partner-built Claude plugin in the anthropics/knowledge-work-plugins repository, in the order that an integration might need it for a single call.

**An event arrives.** The webhook handler acknowledges it quickly with `200` or `204` and does the processing asynchronously.

**The same event arrives again.** Retries are to be expected, along with occasional ordering variance. Idempotency keyed by event ID or call identifiers keeps the duplicate from being handled twice.

**An expected event fails to appear.** The event subscription scope is validated and the webhook logs are checked before delivery is blamed.

**The call passes through its lifecycle phases.** Every call identifier emitted at each phase is persisted. These go into a correlation table keyed by the integration's internal interaction ID, which ties recordings, call path/history and webhook events to one interaction. No single identifier should be relied on across all endpoints.

**The recording is requested.** The request to `download_url` handles redirects while preserving auth headers where they are needed.

**The download is refused.** The `download_url` returns 401 or 403, or a recording or transcript request returns `Invalid access token, does not contain scopes`. The reference says to generate a fresh token from the app that owns the needed scopes, to re-authorize after scope changes, and to verify the token's scope set and not just the app configuration.

**The request is retried.** A fallback retry path is kept for temporary scope or permission regressions.